**When a registry setting seems ignored by Claude Desktop on 3P**

If a configuration key exists in the Windows registry but Claude Desktop on third-party (3P) behaves as though it were unset, check the value type. The app skips `REG_QWORD`, `REG_MULTI_SZ`, and `REG_BINARY`, so keys stored that way are regarded as not set. One more type causes a separate problem: the app cannot read it, but still concludes from it that machine policy is present. That type, which administrators should avoid, is `REG_EXPAND_SZ`.